A Claude Tag routine, a scheduled or run-once task set up in a Slack channel or direct message, isn't deleted when the session it runs in is deleted through the Compliance API. The routine can continue in a new session, or it can be paused or turned off. The **Scheduled work** tab shows a channel's routines. Session deletion is a beta endpoint for Enterprise plan organizations with the Compliance API enabled.